Searching support conversations, keeping watch on service-level agreements (SLAs) and analyzing support metrics can all be done from within Claude, according to one plugin listing in the Claude marketplace. The plugin making that offer is Unthread, and its listing puts it this way: "Search conversations, monitor SLAs, and analyze support metrics directly from Claude."